# How to roll out Trusted Devices for Claude Code Remote Control in a Team or Enterprise organization

Trusted Devices makes members verify their device before viewing or steering Remote Control sessions, which are local Claude Code sessions reached from claude.ai, the Claude mobile apps, or Claude Desktop. It is off by default. On Team and Enterprise plans an Owner turns it on for every member. People on Pro, Max, and Ultra plans instead turn on **Require trusted devices** for themselves in settings, on the Cowork or Account page.

1. **Explain the two requirements.** Members need an enrolled device, and each browser, phone, or desktop app enrolls its own credential. They also need a sign-in at most 18 hours old, unless claude.ai accepts a device-bound sign-in, which some browsers such as Chrome tie to a key stored on the computer.
2. **Warn about running sessions.** Sessions already in progress aren't fully protected and can disconnect from Remote Control. Anyone who sees `Trusted devices now required` starts a new Remote Control session.
3. **Describe enrollment.** First use on a device might prompt a fresh sign-in through the normal flow, including SSO if configured, and that sign-in enrolls the device. Claude Desktop and the mobile apps can enroll unprompted at sign-in, and so can a browser when the member opens a Remote Control session within minutes of signing in.
4. **Mention the email.** Enrollment sends a message titled `Security alert: new trusted device added to your Claude account`. Members should revoke the device if the sign-in wasn't theirs. Some browsers with a device-bound sign-in don't trigger it.
5. **Turn it on.** Open **Organization settings > Capabilities > Remote sessions** (claude.ai/admin-settings/capabilities) and enable **Require trusted devices**. Sessions that start afterward need an enrolled browser, phone, or desktop app.